Claude Code won't start on a managed machine whose provider allowlist leaves nothing permitted. That happens in two cases: the array is empty, or none of its entries is a provider name that Claude Code knows. Either way, all providers are refused. A single unknown name among valid ones is less severe, because Claude Code reports it, discards it, and goes on enforcing the valid entries. The setting with this behavior is `allowedProviders`, which requires v2.1.285 or later.